**What a successful Claude Tag gateway test looks like**

In the logs of a gateway that records subjects and decisions, you want a request whose token cleared all checks and whose subject begins with your organization's **Subject prefix**. To produce that request, open a fresh thread in a channel covered by the connection and have Claude make a small read:

```text
@Claude call GET /list-services on https://gateway.example.com and tell me what it returns.
```

This is how you verify the connection between Claude Tag and your gateway, the service in front of your internal systems.